On a school office's email assistant, a volunteer developer has the button working visually but is unsure what to send when someone presses it. His first draft posts the whole task back to the server, recipient, amounts and all.

The email-agent demo in the claude-agent-sdk-demos repository keeps that request much smaller. In its Actions Specification (v2), an action instance is a prepared one-click operation with its own ID. When the user clicks its button, the frontend sends an execution request that names only the instance and the chat session:

```typescript
// client → server
{
  type: "execute_action",
  instanceId: "act_abc123",
  sessionId: "session_xyz"
}
```

The parameters are not part of this message. The backend looks up the action instance, loads the matching template and runs its handler with the parameters that the agent filled in earlier.